Before his team spends time building an isolated place to run model-written code, engineering manager Olu wants a sense of how much it could save on multi-step jobs.

The pattern under discussion is programmatic tool calling for Model Context Protocol (MCP) clients: the model writes a script that calls tools, a sandbox runs it, and only the final result returns. The MCP documentation illustrates the difference with approximate figures:

- **Direct tool calling:** every intermediate result passes through the model, about 100K+ tokens.
- **Programmatic tool calling:** the model sends a script of roughly 200 tokens to the sandbox, which executes the tool calls and returns a summary of roughly 15 tokens.

These numbers come from an illustrative comparison. The gap exists because intermediate data stays out of the model's context. Olu should weigh it against the cost, since the client has to implement the sandbox environment.